Availability terms for workload authorization grants (WAG), which let a Claude Managed Agents agent call an MCP server under its own identity, are as follows. The platform is the Claude API, the status is beta with access by request, and the beta header value is `managed-agents-2026-04-01`. WAG is not eligible for zero data retention (ZDR), except for self-hosted Managed Agents under Legacy ZDR. Sessions are stateful resources, so a transcript persists until you delete it.